`signature`, the encrypted full thinking on a Claude API thinking block, doesn't vary with the thinking `display` setting. Choosing `"summarized"`, `"omitted"`, `"updates"` or `"titles"` alters the text that a developer sees, while the signature is identical across them. The API relies on it to verify that Claude authored the block and to restore the reasoning when the block returns in a later request. Because the value is opaque, code should neither parse it nor count on a particular length.